The address school.makebox.ai is what the AI School by MakeBox plugin connects to. That plugin, found in the Claude marketplace, offers a personal learning path and practical lessons on AI assistants, agents, Codex, coding agents, MCP and SaaS. Among the items that its listing includes, the one marked "Connects to school.makebox.ai" is the connection called Makebox AI School.